# Decision Guide: Does a Zoom List Endpoint Have Its Own Scope?

Get and List endpoints both use the `read` action in the Zoom granular OAuth scopes below, but they often name different resources. This guide follows the scopes reference in the Zoom plugin from Anthropic's knowledge-work-plugins repository.

**Listing Conference Room Connector (CRC) API Connectors? Use the list scope.** It is `crc:read:list_apiconnectors`, distinct from `crc:read:apiconnector`, which gets one connector. Creating, updating and deleting use `crc:write:apiconnector`, `crc:update:apiconnector` and `crc:delete:apiconnector`. All of them end in `:admin` or `:master`.

**Listing CRC room templates? Use the list scope.** It is `crc:read:list_rooms_templates`, while getting one template uses `crc:read:rooms_template`. The scopes `crc:write:rooms_template`, `crc:update:rooms_template` and `crc:delete:rooms_template` cover create, update and delete, again with `:admin` or `:master` appended.

**Listing Contact Center address book units or contacts? Use the list scope.** Units need `contact_center:read:list_address_book_units:admin`, and contacts need `contact_center:read:list_address_book_contacts:admin`. The singular resources `address_book_unit` and `address_book_contact` carry the `read`, `write`, `update` and `delete` actions for the other endpoints.

**Listing Contact Center address book custom fields? Use the ordinary read scope.** The plugin's reference has no separate list scope for them. Whether the call lists an address book's custom fields, lists a contact's custom fields or gets one field, it maps to `contact_center:read:address_book_custom_field:admin`. Adding, changing or removing a field swaps the action to `write`, `update` or `delete` on the same `address_book_custom_field` resource.